**Saving a prompt to run on demand in Claude Code Desktop**

To keep a prompt ready for reuse without having it fire on a timer, save it as a local scheduled task that has no schedule. Nothing happens until you press **Run now**, and that click is the only thing that starts the task. In Claude Code Desktop this choice is named **Manual**, one of six schedule options in the full-page form and the **Edit** form.